While setting up Claude in Slack for a construction management product, an administrator scripts the first configuration. Removing an unneeded plugin went through, but adding a GitHub repository returned `403` with an error about remote sessions.

The code is `remote_sessions_not_enabled`. The script calls the Claude Tag API, a beta available only to Claude Enterprise organizations, to change a Bundle: a set of instructions, repositories, plugins, credentials, and domain entries. When a Claude organization is not enabled to run Claude's sessions in the cloud, a request that adds to a Bundle can return that `403`. Requests that only remove are allowed, which accounts for the plugin removal succeeding.

Adding or updating a credential or domain entry counts as adding too, so those calls can fail the same way. The administrator should hold off on further removals, which might not be reversible, and ask the Anthropic account team what the organization can change.